Anthropic's financial services guide to building autonomous AI agents says that manual approaches to financial services operations carry hidden costs, and that these costs compound annually. Under the heading "The cost of the status quo", the guide names three of them. First, staff are buried in repetitive tasks. Second, customers leave for better experiences. Third, compliance keeps getting more complex and more expensive.